The grader in Claude Managed Agents (beta) evaluates the artifact that an agent produces against a rubric, the document listing the scoring criteria. The harness provisions it automatically when you define an outcome, which is a description of the end result a session should reach. It runs in a separate context window so that the main agent's implementation choices do not influence its evaluation.